**Four misconceptions about Claude's progress updates**

Progress updates are a beta feature of Claude Platform (header `thinking-display-updates-2026-08-18`). The corrections below apply to the supported models: Claude Fable 5.2, 5.1 and 5, Claude Mythos 5.2 and 5.1, Claude Opus 5.6 and 5.5, and Claude Sonnet 5.6 and 5.5.

**"Showing updates means showing reasoning."** An update is a brief note written between tool calls. It arrives as its own `thinking` block, but an application can show it and leave the reasoning out of view. With `display: "updates"` and the beta, only updates carry text. The misconception has some basis under `display: "summarized"`, where updates have text and nothing distinguishes them from reasoning.

**"Updates come at a steady rate."** The rate varies. These models write fewer of them as effort rises, and fewer again when one tool call follows another in a long chain. An update before any given call can be skipped.

**"Once the agent goes quiet, nothing can be done until the task ends."** An application can step in while the work is under way. It sends Claude a turn-scoped system message that asks for an update. The example titled "Reminding a quiet agent to send progress updates" demonstrates this.

**"The reminder is the same thing as a system prompt instruction."** Both ask Claude for updates, but the request sits in a different place. One approach writes it into the system prompt. The other delivers it as a turn-scoped system message, sent after the application has counted tool-calling steps that passed with no update.

A related trap is treating every update block as displayable. A block can be empty under any `display` value, and the application should show nothing for it.